**Q: My company is on an Enterprise plan and just switched on Trusted Devices. I assume I only have to verify my device if I want to steer a Claude Code session remotely, and that simply watching one is exempt. Is that right?**

No, watching is covered too. When Trusted Devices is on, members of a Team or Enterprise organization have to verify their device before they can either view or steer local Claude Code sessions remotely through Remote Control. Verification comes first in both cases, whether you want to look at a session or direct it. Anthropic announced Trusted Devices as a beta feature on June 25, 2026, and the requirement applies once an Owner has turned on Require trusted devices.